When retry code for refused Claude requests runs on Claude Models on Google Cloud (Google managed), on Amazon Bedrock or on Amazon Bedrock (bedrock-runtime), the developer has two beta header values to choose from. One is `fallback-credit-2026-06-01` and the other is the later-dated `fallback-credit-2026-07-01`. Sending one of them turns on fallback credit, the Messages API beta that bills a retry on a second model as though the conversation had started there.